Nobody at the veterinary clinic chain remembers turning Claude on in the #scheduling Slack channel, yet it is on. The developer reads the channel's stored settings and sees `null` for the on/off value.

In the Claude Tag API (beta, Claude Enterprise organizations only), `enabled` is a boolean that controls whether Claude is on. Its value comes from the nearest level that sets it: first the channel, then its workspace, then the organization's Slack defaults. If no level sets it, the value is `true`. A `null` on the channel therefore doesn't mean off; either a broader level says `true`, or nothing is set anywhere and the default applies.

To turn Claude off for this channel, the developer stores an explicit value with Update Slack Channel:

```json
{"settings": {"enabled": false}}
```